For a developer looking for an up-to-date Zoom Apps example to study, the Zoom plugin's zoom-apps-sdk migration guide singles out one official sample repository as the best reference. That sample depends on `@zoom/appssdk` at ^0.16.26, the same range the guide recommends for package.json, and is marked current, whereas the other listed samples are outdated or slightly outdated. The repository is zoomapps-sample-js.